Context editing and compaction are server-side Claude API levers for bulky results that pile up across a long agent loop. A client-side prune at natural boundaries is an alternative, but only on models that don't run the preserved thinking check; on models that do, editing earlier turns client-side invalidates later thinking. Every edit also breaks the prompt cache from that point onward. Skip these levers when loops are short or the cleared content is still needed.